# Briefing: The Apify Plugin for Claude

**What it is.** Apify is a plugin listed in the Claude marketplace. With it, a user can run ready-made Actors from Apify, or build and publish Actors of their own. The marketplace listing describes Apify as "the largest marketplace of tools for AI," which is the listing's own characterization.

**The central term.** Nearly everything in the plugin revolves around the Actor. According to the listing, Apify Actors are serverless cloud programs for web scraping, automation and data processing. A ready-made Actor is one that already exists on Apify, and a custom one is written by the user.

**What ships with it.** The plugin contains five skills and one agent. The skills are:

- `apify-actor-development`
- `apify-actorization`
- `apify-generate-output-schema`
- `apify-sdk-integration`
- `apify-ultimate-scraper`

The single agent carries the plugin's own name, `apify`.

**How the agent fits in.** The `apify` agent covers web scraping, automation and Actor development. It works by routing: it takes a user's request and sends it to the appropriate skill or MCP tool, choosing the destination based on the intent of the request.

**Counts to remember.** The plugin offers two ways of working with Actors, running existing ones or creating and publishing new ones. It bundles six components in all, five of them skills and one of them the routing agent.